**Rolling out a plugin scan before credentials are in place**

An organization can add the same scanning workflow to every repository and supply credentials later, one at a time, because the AI review skips gracefully wherever no Anthropic auth is set. Credentials take one of two forms: a static `ANTHROPIC_API_KEY` secret, or Workload Identity Federation inputs (`anthropic-federation-rule-id` and its companions) that trade the job's GitHub OIDC token for a short-lived access token without any static key. No bot is required. The action built this way is scan-plugins, from the anthropics/claude-plugins-community repository.

```yaml
with:
  anthropic-api-key: ${{ secrets.ANTHROPIC_API_KEY }}
```